The elapsed-time clock for Claude API agents, a marker like `[elapsed 252s]` appended to the newest `user` message before each request, is compatible with prompt caching. Earlier clocks stay where they were written, and the system prompt doesn't change, so the cached prefix still matches on the next request. In a team made of a lead agent and helpers, every agent reads the same clock. Anthropic's Claude Opus 5.5 measurements were set up this way.